Graduation is behind Kwame and the bar exam is ahead. He wants more essay practice, has a fresh stack of practice questions to add, and can now study in longer blocks.

Those three needs map to three groups in the study profile of the law-student plugin, from Anthropic's claude-for-legal repository, all reachable through `/law-student:customize`:

- **Bar prep** covers which exam (UBE or state), subjects in rotation, weak-subject flagging, and MBE versus essay cadence. His essay balance is set here.
- **Seed materials** covers casebook paths, prior outlines, graded essays, old exams, MBE sets, syllabi and papers. His new question sets go here.
- **Study workflow** covers session length, the flashcard Leitner bucket schedule, exam forecast cadence and cold-call prep timing. His longer sessions go here.

He picks one group, makes that change, and moves to the next.